**Default Claude button sizes**

The Claude button, for sign-in or Linked billing in Claude Platform OAuth (beta), has these sizes at its default 14-pixel font size on a page whose root font size is 16 pixels:

| Part | Size |
| --- | --- |
| Height | 40 pixels |
| Padding | 8 pixels above and below, 12 pixels at the sides |
| Corner radius | 8 pixels |
| Border | 1 pixel |
| Logo | 20 by 20 pixels |
| Gap between logo and words | 10 pixels |
| Text | 14 pixels, weight 500, system sans-serif font |